**Q: Writing detection rules for Claude Code. Which event gives allow/deny plus the origin of the decision, and how do I isolate hook refusals?**

Query the `tool_decision` OpenTelemetry event. Its key attributes are `decision`, `source`, `classifier_verdict`, `permission_mode`, and `tool_name`. Together they show whether a tool call was allowed or denied and where the decision came from, such as configuration, a hook, or the user. Setting `OTEL_LOG_TOOL_DETAILS=1` adds `tool_parameters`.

For tool calls that a hook refused, filter `tool_decision` to events where `decision` is `"reject"` and `source` is `"hook"`. The key attributes for that rule are `decision`, `source`, and `tool_use_id`.